# Design note: a high-effort coding tier on Claude Sonnet 5.5

**Context.** Our coding agent on the Claude API gets a second tier for difficult tasks, using `xhigh` or `max` effort. Effort sets how much Claude Sonnet 5.5 thinks.

**Admission rule.** A task type enters the tier only after evals show a quality gain, as thinking and replies are much longer at these levels. The tier always has up-front thinking, because `between_tools`, the thinking setting that turns it off, isn't accepted at `xhigh` or `max`.

**Behavior to manage.** Once a task is complete, Claude Sonnet 5.5 at these levels can open its own review and verification rounds, sometimes launching subagents when the harness supplies them, and can make related fixes it noticed while working. These take time and tokens. Routine tasks therefore stay at `high` or lower, where this rarely occurs.

**Prompt 1: aim the thoroughness at the task.**

```text
When the work the user asked for is done and its checks pass, stop and report. Don't start extra rounds of review or hardening on your own, and don't launch reviewer subagents unless the user asked for a review. If you think a deeper review is worth doing, say so at the end.
```

In Anthropic's testing on coding tasks at `max` effort, this ended reviewer subagent launches and lowered session cost by about a third, with quality unchanged. The main agent's self-started reviews become less frequent but still happen sometimes.

**Prompt 2: keep diffs to the request.**

```text
When the work the user asked for is done and checked, stop and report. Don't add features, tests, files, docs, or refactors that weren't asked for. If you think one would help, mention it at the end instead of doing it.
```

At `xhigh` and `max`, this paragraph makes Claude Sonnet 5.5 add fewer unrequested items and produce smaller changes overall.